**A newsroom's clean-up script touches the wrong things**

Between turns, a newsroom's fact-checking tool tidies its Claude Messages API conversation: it rewords tool entries, shortens old outputs and discards material after a summary. The tool uses preserved thinking and runs public-records requests as async tools, whose calls can deliver results later. The developer needs to know which clean-ups are risky.

These edits, among others, can fail the preserved-thinking prefix check:

- adding or editing the entry for the wait tool, which Claude calls to wait on a running call
- editing a result that comes before a response with a thinking block
- after a compaction summary, dropping or editing a call that was still running at that point, or that call's latest result before it

The outcome of a failed check depends on the model. New running results and late results, placed at the end of the conversation, pass.